**Adjusting a tool call before it runs (Claude Agent SDK)**

Sanitizing a path, cleaning up parameters, adding a constraint or narrowing access doesn't require denying Claude's tool call. An application can edit the tool's input first and still allow the call, so that the edited input is what executes. The edit happens inside the approval callback, `canUseTool` in TypeScript or `can_use_tool` in Python, which puts the new input in the allow result's `updatedInput` or `updated_input` field. This response is called approve with changes.